**Q: Several of our staff have email aliases. If someone types the alias on the Claude for Government sign-in page, won't we end up with duplicate accounts?**

Typing an alias does not produce a second account. During single sign-on, Claude for Government works out who the person is from what your identity provider returns, and the address entered in the sign-in box is not what identifies them.

The case that does produce another account is a separate identity in your identity provider with its own email address. That identity receives its own account when your tenant's routing rules place it. Routing rules are the instructions that assign a matching person to an organization.